An engineer writing an internal release-notes bot in Go has pointed her agent at GitHub's MCP server and is searching the agent definition for a place to paste the login. In Claude Managed Agents (the `client.Beta` namespace of the Go SDK), that login belongs elsewhere. The agent declares the MCP server without auth, giving a name and URL:

```go
MCPServers: []anthropic.BetaManagedAgentsURLMCPServerParams{{
    Name: "github",
    URL:  "https://api.githubcopilot.com/mcp/",
}},
```

Credentials for MCP server URLs live in a vault, a separate container object. The session brings the two together through the `VaultIDs` field of `anthropic.BetaSessionNewParams`:

```go
session, err := client.Beta.Sessions.New(ctx, anthropic.BetaSessionNewParams{
    Agent:         anthropic.BetaSessionNewParamsAgentUnion{OfString: anthropic.String(agent.ID)},
    EnvironmentID: environment.ID,
    VaultIDs:      []string{vault.ID},
})
```

`VaultIDs` is a slice of strings, so one session can attach a single vault or several. Here `agent`, `environment` and `vault` are objects she created earlier.